**Changing the MCP Inspector's callback path or using a URL as its client ID**

By default, an authorization server redirects back to the MCP Inspector web client at `/oauth/callback`. When a client registration lists some other path, enter that path as the **Callback path** and read the resulting redirect URI shown under it; this field is in Client Settings under **OAuth Redirect**. A separate case arises with authorization servers that support Client ID Metadata Documents (CIMD), where the Inspector can present a URL as its client ID. That URL goes in the Client Settings field named **OAuth Client ID Metadata Document**.